In "Building AI agents for startups", Anthropic recommends making agent decisions visible. When something goes wrong or a decision seems off, the team needs to trace exactly how the agent reached its conclusion. The article advises building observability, the ability to see how an agent arrived at its decisions, into systems from day one, and it warns that retrofitting observability into complex agents is painful.